**Our export arrived as several ZIPs. Can I extract them all together?**

*We're a big Enterprise org, and our Claude data export came as multiple ZIP files. My habit is to select everything and unzip into one directory. Any reason not to?*

Yes, avoid doing that here. When a Claude organization data export is large, it may split the artifact list (the list of artifacts with a link to each) across several ZIP files, and those parts may overwrite each other if extracted to the same place. Unzip each ZIP file into its own folder instead. This applies to exports run by Primary Owners on Team plans as well as Enterprise plans.